**`"summarized"`: the value that returns thinking text**

`"summarized"` is the value of `display` that makes Claude 4.7 and later models return thinking text through the Claude API. Until a request sets it, those models, Claude Opus 5.6 among them, send thinking text back empty. This default is one to check whenever a move from extended thinking to adaptive thinking also changes the model. An application that shows thinking text to its users has to set `display` as part of that move.